**Team memo: standard thinking settings for our Claude API services**

To everyone who owns a multi-turn service: please confirm two things about thinking blocks, the blocks in which Claude returns its reasoning.

**Know your model's retention default.** Thinking from all earlier turns is kept by Claude Opus 4.5, 4.6, 4.7, 4.8, 5, 5.5 and 5.6; Claude Sonnet 4.6, 5, 5.5 and 5.6; Claude Haiku 5.5; Claude Fable 5, 5.1 and 5.2; Claude Mythos 5, 5.1 and 5.2; and Claude Mythos Preview.

A smaller group keeps just the turn in progress: Claude Haiku 4.5, plus Claude Sonnet 4.5, Claude Opus 4.1, Claude Opus 4 and Claude Sonnet 4 wherever a platform still serves them. For these, the first user message that isn't a tool result triggers the removal of earlier blocks.

If the default doesn't suit your service, thinking block clearing changes it in either direction. Remember that progress updates are covered by clearing too.

**Choose thinking settings once per conversation.** Both the thinking settings and the effort level belong to the prompt, which ties them to what prompt caching has stored. Switching `thinking.type` or adjusting `budget_tokens` between requests makes the cached messages miss. Whether the cached tools and system prompt also miss varies by model.

Because of that variation, our cost plans use the conservative assumption: a change to the thinking type, the budget or the top-level effort invalidates the whole cache. A service that needs such a change in the middle of a conversation should budget for a full miss on that request.